An account manager at a project management software vendor keeps a private list of escalations that she believes were ranked at the wrong severity. The latest is ESC-4472, where the customer cannot bring a new team on board.

Claude Tag, which triages her escalations channel, fixes a severity or an owner from a reply in the escalation's thread, so the list is not needed. She can write there:

"ESC-4472 is a P2 because the customer cannot onboard a new team. Remember this for the channel."

The first sentence gets the severity changed. The second matters separately: Claude remembers a correction for the channel when asked, through channel memory, the feature that keeps such corrections for that channel. Wrong owners are corrected the same way, and anyone in the channel can make the correction.